Retrying has not helped a developer at a textbook publisher. She wants Claude to open a separate conversation under each new post in three Slack channels: one shared with an outside printer, one shared across the publisher's workspaces, and one that was started from another channel. All three return `400`.

She is setting `reply_mode` to `{"type": "thread"}` through the Claude Tag API, which is in beta for Claude Enterprise organizations only. These refusals are permanent for such channels. The `thread` mode is never available in a channel shared with another organization or across workspaces, nor in a code channel, meaning one started from a parent channel. A channel where Claude hasn't been used is excluded too.

Her script should skip `thread` for these channels and choose another mode, such as `mention_only`. It also needs to handle a wider case: `thread` might not be available to the organization at all.